Two abilities are missing from a Claude Platform on AWS role whose only IAM statement allows `aws-external-anthropic:*` on one workspace ARN. It is not permitted to authenticate with an API key, and it is not permitted to open the Claude Console. The actions behind those abilities do not bind to a workspace ARN, so the workspace-scoped wildcard never grants them. They are `CallWithBearerToken` for API keys and `AssumeConsole` for the console.